Auditing a single HubSpot deal, presenting the findings and pausing until the user approves them is what the cleanup path of the crm-autopilot skill is for. Anthropic demonstrates this path with a fictional scenario, "clean up a stale deal," in which the request is "Clean up the Acme Q2 Expansion deal." That example file sits under `small-business/skills/crm-autopilot/reference/examples/cleanup-deal.md` in the anthropics/knowledge-work-plugins repository on GitHub, as part of the Small Business plugin.